**The expansion tracker in the international-expansion skill**

The employment-legal plugin in Anthropic's claude-for-legal GitHub repository includes a skill named international-expansion, a reference implementation-planning framework for hiring abroad. Its front matter sets `user-invocable: false`, so nobody calls it directly. The /expansion-kickoff and /expansion-update commands load it.

In Step 5 of its workflow, the skill has Claude write a new YAML file that holds every open item found in Steps 2-4, which cover structure framing, cross-functional questions and the outside-counsel briefing. The file persists across sessions and lives at `~/.claude/plugins/config/claude-for-legal/employment-legal/expansion-[country-slug].yaml`.

The template opens with the work-product header, which comes from the plugin configuration and differs by user role. These top-level fields follow it:

```yaml
country: [Country name]
country_slug: [lowercase-hyphenated]
kickoff_date: [ISO date]
first_hire_target: [ISO date or "TBD"]
headcount_12mo: [N]
roles: [list]
strategic_commitment: [testing / long-term]
eor_or_entity: [EOR / entity / undecided]
outside_counsel_engaged: [true / false]
pe_risk_flagged: [true / false]
last_updated: [ISO date]
```

The first six fields describe the expansion itself: where it is, when it began, when the first person should start, how many hires are planned over 12 months and in which roles. The other five record where the project stands. `strategic_commitment` separates a test from a long-term move. `eor_or_entity` shows whether hiring will run through an employer of record (EOR) or an entity, or is still undecided. Two true/false flags show whether outside counsel is engaged and whether permanent establishment (PE) risk has been raised, and `last_updated` carries an ISO date.